Collaborate Mode and App Communication are two distinct features of the Zoom Apps SDK (`@zoom/appssdk`), the JavaScript library for web apps in Zoom's embedded browser. Collaborate Mode provides shared app state across participants. App Communication provides message passing between instances of an app, for example between the main client and a meeting. The `zoom-apps-sdk` skill in the partner-built Zoom plugin lists them as separate items in its SDK overview.